# Upgrade checklist: what to retest when moving to Claude Code 2.1.97

This checklist is for a team that maintains its own Claude Code plugin and is upgrading from a version older than 2.1.94. It covers changes from 2.1.94 (April 7, 2026) and 2.1.97 (April 8, 2026).

**Retest skill names.** Find any plugin that declares `"skills": ["./"]`. Release 2.1.94 stopped deriving the invocation name of such a skill from the directory basename and took it from the skill's frontmatter `name`. The benefit was one name regardless of how the plugin was installed. If the directory and the `name` field differ, team notes that quote the directory name need updating.

**Review plugin output styles.** The `keep-coding-instructions` frontmatter field became supported in plugin output styles in 2.1.94, so a style that carries the field is worth trying again.

**Expect fewer prompts in Accept Edits mode.** Release 2.1.97 extended auto-approval to filesystem commands that start with a safe environment variable or a process wrapper. A quick test is to ask Claude to run `timeout 5 mkdir out` in that mode. Teammates should also know that a deletion written as `LANG=C rm foo` was among the forms approved automatically.

**Open a Cedar policy.** Files ending in `.cedar` or `.cedarpolicy` gained syntax highlighting in 2.1.97.

**Tell API developers about `/claude-api`.** In 2.1.97 the skill was updated so that Managed Agents were covered next to the Claude API; the following day's 2.1.98 release listed the same update.

**Confirm the version** with `claude --version` before recording results.